**Q: If I turn on TLS termination in srt without giving it a CA, I'm guessing it makes one itself and ordinary sites' certificates keep verifying. Is that so?**

That is so. With the experimental `network.tlsTerminate` setting, Anthropic Sandbox Runtime (srt) decrypts HTTPS requests in-process and points the sandboxed process at a trust bundle. The bundle contains the MITM (man-in-the-middle) CA, which is the one you name with `caCertPath` and `caKeyPath`, or an ephemeral CA if you omit them. It also contains the host's regular roots. Because both are present, certificates minted by the proxy and real upstream certificates both verify inside the sandbox.